`enable-outbound-web-identity-federation` and `start-trusted-access-program-account-application` are the first two AWS CLI commands, run in that order, for a company applying to be an Enterprise Frontier Safeguards (EFS) platform, one that serves Claude to its own customers through Amazon Bedrock. The first lets AWS confirm to Anthropic that the account belongs to the applicant. The second starts the application, and its response contains an `applicationToken`.

```bash
aws iam enable-outbound-web-identity-federation

aws bedrock start-trusted-access-program-account-application \
  --program-identifier anthropic-efs-platform \
  --region us-east-1
```